The deploy script for a customer-support tool installs `jq` only to trim Claude API responses down to a few fields. The Anthropic CLI, `ant`, does that trimming itself with the global `--transform` flag, which applies a GJSON path to the response. GJSON is a path syntax for picking values out of JSON.

On list endpoints, the path runs against each item and not against the envelope that wraps the items. The script's author therefore writes it as if looking at a single agent:

```sh
ant beta:agents list --transform '{id,name,model}' --format jsonl
```

Every agent, a beta resource under `beta:`, comes out reduced to those three fields. The exception is `--format raw`: combined with that format, `--transform` applies to the whole page, so the path must be written for the page's structure.